**When a PHP client falls back to the `default` profile**

If no `active_config` file exists on disk, older Anthropic PHP SDK versions used no active profile. The release for Claude API version `2026-10-21` uses the profile called `default` in that case. It gets there last, after finding nothing in `ANTHROPIC_API_KEY`, then `ANTHROPIC_AUTH_TOKEN`, then `ANTHROPIC_PROFILE`, then the workload identity federation variables. The federation variables now outrank the active profile, which reverses the older order. This search happens only when `Anthropic\Client` is built without a credential argument:

```php
$client = new Client();
```